**What's the minimum set of accounts a crypto org needs before ERP rules can be built in Tres Finance?**

The TRES Finance plugin's `tres-erp-rule-suggestions` skill says every organization needs at least these:

- Inventory accounts, per asset in by_asset cost basis mode or per wallet in by_wallet mode.
- A gain account of INCOME or OTHER_INCOME type.
- A loss account of EXPENSE or OTHER_EXPENSE type.
- A fee account of EXPENSE type for gas and network fees.
- Income accounts (staking rewards, revenue) and expense accounts (operations, payments), based on the tags present on transactions.

One more is conditional. A clearing account of ASSET type is needed if clearing tags such as SWAP or BRIDGE exist.